**Upgrading from Claude Opus 5.5 to Claude Opus 5.6. Anything new about which account can reuse the thinking blocks?**

Yes. Claude Opus 5.6 is one of six models whose thinking blocks (the reasoning that the API returns and your code sends back on later turns) are tied to an account under preserved thinking. The other five are Claude Fable 5.2, Claude Mythos 5.2, Claude Sonnet 5.6, Claude Sonnet 5.5 and Claude Haiku 5.5. A block from any of these works in two places only: the account that produced it, or an account linked to that one. Anywhere else, the API drops it without billing it or failing the request. Check how your platform defines "your account", because the definition differs from one platform to another.